**Update Workspace on Google Cloud (Anthropic managed)**

Update Workspace, a beta endpoint, is called on Google Cloud (Anthropic managed) through the host `claude.googleapis.com`. The URL contains the Google Cloud project, then `locations/global/claudeOrganization/invoke`, then the path `/v1/organizations/workspaces/$WORKSPACE_ID`. The example curl request takes its bearer token from `gcloud auth application-default print-access-token` and sends the `anthropic-version` and `Content-Type` headers.

```bash
curl https://claude.googleapis.com/v1/projects/$ANTHROPIC_GOOGLE_CLOUD_PROJECT/locations/global/claudeOrganization/invoke/v1/organizations/workspaces/$WORKSPACE_ID \
    -H 'Content-Type: application/json' \
    -H 'anthropic-version: 2026-10-21' \
    -H "Authorization: Bearer $(gcloud auth application-default print-access-token)" \
    -d '{"name": "Workspace Name"}'
```